Order matters when a Slack channel or workspace is being retired: the export comes first, and the removal or disconnection second. Even a timely export may lack some of what was posted, because not every Slack post is delivered to Claude, so an organization needing all posts should hold on to its own Slack history. Both points concern Claude Tag session transcripts, retrieved by Claude Enterprise organizations through the Compliance API remote session endpoints.